# How to branch or pick up a Claude Code Remote Control session

Remote Control links claude.ai/code and the Claude mobile app to a Claude Code session that runs on your own machine. It works on Pro, Max, Ultra, Team, and Enterprise plans and does not support API keys. On Team and Enterprise, an Owner must enable it first.

**Branch with a fork.** A fork is a new session that carries the conversation forward from a chosen point, so you can test another approach without interrupting the original.

1. Check that the machine runs Claude Code v2.1.277 or later.
2. Open the session at claude.ai/code.
3. Select **Fork** in the session's menu, or fork from an earlier message in the transcript.
4. Find the fork in your session list. The original keeps running.

Some sessions can't be forked. A `claude remote-control` server launched with `--spawn session` has room only for its one session. Claude Code also declines when the VS Code extension, or another app built on the Agent SDK, hosts the session. If it declines because the session is busy, retry once the session is idle.

**Pick up a session you left connected.** If you connected with `claude --remote-control` or `/remote-control`, resume the conversation where you started it. In a terminal, run `claude --continue` or `claude --resume`. In the Desktop app or VS Code, resume and then, if Remote Control is off, run `/remote-control` to reattach the conversation to its existing claude.ai session.

**Move it between terminals.** Resuming in a second terminal while the first still has Remote Control on shows a `Remote Control not started here` notice. Running `/remote-control` in the second terminal moves Remote Control there.